To publish reusable instructions from a Model Context Protocol (MCP) server written in Python with FastMCP, a developer writes a function that returns a list of messages, annotated as `list[base.Message]`. Placing the `@mcp.prompt` decorator above that function, with a name and a description, turns it into a prompt. The version below is named `format` and describes itself as rewriting a document in Markdown.

```python
from mcp.server.fastmcp.prompts import base

@mcp.prompt(
    name="format",
    description="Rewrites the contents of a document in Markdown format",
)
def format_document(
    doc_id: str = Field(description="Id of the document to format"),
) -> list[base.Message]:
    # Return a list of messages
```